A coach at a youth swimming club needs a welcome letter for new families, delivered as a Word file, and has no existing document to start from. Her nephew, who writes JavaScript, wonders how Claude would build it.

For a new Word document made from scratch, the docx skill in Anthropic's claude-agent-sdk-demos repository tells Claude to use docx-js, which creates Word documents with JavaScript or TypeScript. The workflow has three steps. Claude first reads the skill's reference file `docx-js.md` in full. It then writes a JavaScript or TypeScript file that builds the content from the Document, Paragraph and TextRun components. Finally it exports the result as `.docx` using `Packer.toBuffer()`. The skill says Claude can assume all dependencies are installed. This route is for new documents; existing ones are edited with a Python library instead.